Twenty minutes of clicking through Claude Console have not turned up the button that a developer at an agricultural-equipment dealer expected. She is an organization admin, the dealer is on Claude Enterprise, and her reporting tool needs a credential that reads chats and projects.

She is in the wrong place and may hold the wrong role. The Compliance API has two key types, each with its own home:

- A Compliance Access Key, which gives full Compliance API access including chats, files and projects, is created in claude.ai by the primary owner or an organization owner.
- A Console Admin API key, which gives access to the Activity Feed of organization events, is created in Claude Console by an organization admin.

For chats and projects, she asks an owner to create the key in claude.ai. An events-only tool could use a key that she creates herself while the Compliance API is enabled.